**The patching gap and how to close it**

Finding a vulnerability and fixing it are separate problems, and recent data shows the fixing falling behind. In "Seven security projects for defenders to start now" (December 18, 2026), Anthropic Cybersecurity Lead Michael Moore cited Verizon's latest Data Breach Investigations Report. Organizations fully remediated only 26% of the CISA Known Exploited Vulnerabilities found in their environments in 2025, down from 38% the year before. The median time to full resolution rose from 32 days to 43.

Anthropic observed the same pressure in Project Glasswing, where progress was limited by how quickly vulnerabilities could be verified, disclosed, and patched. As of December 5, 2026, Claude models had surfaced 60,727 candidate vulnerabilities in open-source software. Anthropic had reported 5,279 of them to maintainers, and 1,424 had been patched.

The targets Anthropic recommends are far shorter than 43 days. Critical flaws in internet-facing systems should be patched within 24 hours of a patch's release, and other exploited or reachable vulnerabilities within days. A patch is not the only route, since a configuration or security posture change can sometimes mitigate a vulnerability on its own.

Moore argues that few organizations can reach those targets by asking people to work faster, so the process itself has to change. Every asset and repository should have an owner, which lets findings route automatically. Priority should follow exploitation and reachability in the organization's own environment, using inputs like EPSS and SSVC, rather than CVSS score alone. Certain classes of change, such as OS updates, security fixes to dependencies, and base image rebuilds, should be pre-approved so that they ship without slow processes like change boards.